The second sentence of the verification paragraph recommended for Claude Sonnet 5.5 coding system prompts rules out weak checks and sets how missing dependencies are installed:

```text
A syntax-only check, or a check command that failed to start, does not count; if all that is missing is the project's declared dependencies, install them with its own package manager and lockfile (for example, npm install or pip install -r requirements.txt), never through sudo or the system package manager, unless told not to.
```

The install step applies when declared dependencies are the only thing missing, and an instruction not to install them overrides it.